**Can I just put a "•" character at the start of each paragraph to make bullets in a Word file generated with the `docx` library?**

No. The docx skill tutorial (docx-js.md), which Claude follows in the resume-generator demo of the anthropics/claude-agent-sdk-demos repository, says never to use unicode bullets. They create fake lists that don't work properly, rather than real Word lists. It marks both of these as wrong:

```javascript
// new TextRun("• Item")           // WRONG
// new SymbolRun({ char: "2022" }) // WRONG
```

The tutorial tells Claude always to build lists through the Document's `numbering` config, the place where the `docx` JavaScript library defines lists, using `LevelFormat.BULLET` for bullets. Each list item is then a paragraph that points to an entry in that config.